**How to adjust limits, telemetry and Bash output in Claude Code 2.1.269**

Claude Code 2.1.269 added several configuration names. This guide goes through them by task.

**Give a slow gateway more time.** When Claude Code works through an LLM gateway, model discovery uses the gateway's `/v1/models` endpoint, and that discovery has a timeout of 3 seconds by default. Set the environment variable `CLAUDE_CODE_GATEWAY_MODEL_DISCOVERY_TIMEOUT_MS` to extend it.

**Run more workflow agents at once.** The Workflow tool limits how many agents run concurrently in a single run. `CLAUDE_CODE_WORKFLOW_MAX_CONCURRENT_AGENTS` raises that per-run limit and accepts values from 1 to 256. It is meant for inference-bound fan-outs, in which a run spreads work over many agents and inference is the limiting factor. The value below is one example from the allowed range:

```bash
CLAUDE_CODE_WORKFLOW_MAX_CONCURRENT_AGENTS=64 claude
```

**Tag telemetry by repository.** Use `OTEL_METRICS_INCLUDE_REPOSITORY` to attach `vcs.*` repository attributes to the OpenTelemetry metrics and events that Claude Code emits. Commit events can carry more: they get `vcs.ref.head.*` attributes with `OTEL_LOG_TOOL_DETAILS`. Anyone who wants those attributes on commit events should therefore account for both names.

**See what a shell command edited.** The Bash tool is the tool through which Claude Code runs shell commands. When it handles file edits, its result can include a diff of the files that the command changed. This behavior belongs to a setting, `bashEditDiffEnabled`, whereas the gateway timeout and the workflow limit are environment variables.